Someone working in Claude who wants to open a client's plan without context switching can do so by connecting Conquest to Claude. The same connection lets that person check progress toward the client's goals and look through strategies offered by Strategic Advice Manager® (SAM). The Claude marketplace plugin that makes this connection is called the Conquest MCP Server.